`/resume` and `/teleport` interact with Remote Control differently as of Claude Code 2.1.325. Both commands now disconnect first when the connected session has a share link. They also disconnect first when it can't be checked whether the session has one. After such a disconnect, running `/remote-control` connects again.